# Reading an agent's log, line by line

This illustrative log comes from a research agent that calls `claude-opus-5-6` through the Claude Messages API. Its `crawl_site` tool is async: call `toolu_11` was answered with `status: "running"`, and its output follows in late results, which are further `tool_result` blocks for the same call.

```text
A  request 4 sent, carrying a late result for toolu_11
B  crawler output 1 ready, request 4 in flight -> queued
C  crawler output 2 ready -> queued
D  user message arrives, not urgent -> held
E  response 4: Claude calls read_file
F  request 5: read_file result + one block for toolu_11
G  response 5: end_turn, with text
H  request 6: held user message
```

**Why B is queued.** Claude must respond between any two results for one call. Appending another `user` message would not help, since the API merges consecutive `user` messages. Output 1 belongs in the message after response 4.

**Why F has a single block for `toolu_11`.** A message allows one result per call. Outputs 1 and 2 are joined with a line break under the `status` of output 2, the newest. The same joining is forbidden with a call's first running result.

**Why the output rides in F.** Response 4 called a tool, so the late result joins the message that answers that call. After a nonempty response that ended the turn, it could have been the entire message. Empty responses, and server tool or MCP connector calls that still lack a result, follow their own rules.

**Why D waits until H.** Anthropic recommends a reply instruction that goes at the end of a wait answer. While Claude calls other tools, no wait answer exists to hold it, and Claude's reply often fails to reach the application. A message that can wait is kept until Claude calls only `wait` or ends its turn.